An announcement to staff is the natural follow-up once an Owner or Primary Owner adds an AWS KMS key to a Claude Enterprise organization. Users should hear which features changed, since the permanent addition switches off or alters some of them for everyone. If they ask what the key covers, the answer is data written from the time it was added onward. That forward-looking coverage is how a customer-managed encryption key (CMEK) works on Claude Enterprise.